Student pilots at a flight school get written debriefs after simulator lessons. The developer wants the assistant to put more work into each one and has been hunting for a separate setting next to the model name.

On a Claude Managed Agents agent, the saved configuration that sessions run from, that setting lives inside `model`. The field accepts a bare Claude model ID string such as `"claude-opus-5-6"`, or an object shaped `{id, speed?, effort?, inference_geo?}`. The debrief agent needs the object:

```json
{"name": "Sim debrief", "model": {"id": "claude-opus-5-6", "effort": "high"}}
```

`effort` takes `low`, `medium`, `high`, `xhigh` or `max`. `speed` selects fast mode on a model that has it, as in `{"id": "claude-opus-5-5", "speed": "fast"}`. `inference_geo` accepts `"us"` or `"global"` and returns a 400 on a model without geographic pinning. An agent that needs none of the three can keep the bare string.